During code review at a farm equipment dealer, someone notices that the parts-lookup assistant calls Claude in two different ways. One C# file goes through `client.Messages`, another through `client.Beta.Messages`, and a shared helper written for the first will not accept what the second uses.

The two paths of the official Anthropic C# SDK each have their own family of types. Calls on `client.Messages.*` use the non-beta types from `Anthropic.Models.Messages`, such as `ContentBlock`, `TextBlock` and `ToolUseBlock`. Calls on `client.Beta.Messages.*` reach the beta endpoint and use the types from `Anthropic.Models.Beta.Messages`, such as `BetaMessage` and the `BetaTool*` classes. The feature decides the path: the memory tool is non-beta, while task budgets are beta. The fix is to import, in each file, the namespace that belongs to the path it calls, and to write helpers against those types.